When customers' traffic contains protected health information (PHI), planning to separate it comes ahead of accepting any EFS terms. An organization faces a trade-off on Claude Platform: one that processes PHI doesn't receive Enterprise Frontier Safeguards (EFS), and one confirmed in the Verification Portal as not processing PHI loses the option of HIPAA readiness. That confirmation is among the portal choices that are hard or impossible to reverse.